A startup's head of solutions has an in-house tool that speeds up client rollouts, and a board member asks whether clients could use it themselves. She looks for a company that stood at the same fork.

Cresta did, with Conductor, its agent for building customer experience agents. Cresta originally built an early version of Conductor using Claude Sonnet and Claude Opus, and its purpose was to help internal teams support customer deployments. The open question at that stage was whether Cresta could turn the system into a product that customers could use to build agents directly within the platform. According to Anthropic's October 5, 2026 profile, success in the internal work gave the team confidence to bring the same capabilities to customers and partners, and Conductor became a product only once its output matched what an engineer with deep AI expertise would build.